The Files API removes the need to send the same file with every Claude request. After a single upload, later requests point to the file through its `file_id`. The API also covers downloads: files that skills or the code execution tool create can be retrieved with it. On Claude Platform it therefore serves both reusable input files and generated output files.